Two similar configuration files sit in the `compose` directory of a developer who is building a library book-recommendation agent, and she is unsure which one to open. Her self-hosted Claude Managed Agents development stack runs with the release's mock sign-in provider, which she added to try the console with throwaway data.

For that stack, server settings go in `compose.config.oidc.yaml`. `compose.config.yaml` is the wrong file to edit here. After saving her change, she restarts the server container:

```bash
docker compose restart cma-server
```

She runs this in her `docker compose` terminal. If that terminal is newly opened, she first runs `export COMPOSE_FILE=docker-compose.yml:docker-compose.oidc.yml` again, because the export applies only to the terminal in which it was typed.